**Logging MCP calls and results from a Go response**

My MCP Connector request via `client.Beta.Messages.New` succeeds. Now I want to log which server and tool were called, with what input, and what came back. Which blocks do I look for?

**Answer:** Loop over `response.Content` and type-switch on `block.AsAny()`. For the MCP Connector (beta, on the Claude API), the Anthropic Go SDK has one block type for the call and another for the result:

```go
for _, block := range response.Content {
    switch b := block.AsAny().(type) {
    case anthropic.BetaMCPToolUseBlock:
        fmt.Println("call:", b.ServerName, b.Name, b.Input)
    case anthropic.BetaMCPToolResultBlock:
        fmt.Println("result:", b.IsError, b.JSON.Content.Raw())
    }
}
```

`BetaMCPToolUseBlock` gives you the server name, tool name and input. On `BetaMCPToolResultBlock`, `IsError` flags an error result, and `b.JSON.Content.Raw()` returns the raw content.